**What a `uprof_` ID is for**

An identifier beginning with `uprof_`, like `uprof_011CZkZCu8hGbp5mYRQgUmz9`, is the ID of a user profile in the Claude API, meaning a record of an entity that a platform serves. To tell the API which profile to change, a caller places that string in the URL path of the update request. The slot it fills is the `user_profile_id` path parameter, the last segment of the Update User Profile route `POST /v1/user_profiles/{user_profile_id}`.